Removing an Artifact for good through Anthropic's Compliance API also removes every version of it, and there is no way to reverse the deletion. An Artifact is a page or site from a Claude product, or a document made from a built-in type such as Claude Docs. The destructive call is `DELETE /v1/compliance/apps/code/artifacts/{artifact_id}`, which Anthropic names the Delete Code Artifact endpoint.